When Noor set up the Claude Team plan for her event-planning company, she chose to keep her personal account. This morning she is working with the team's account open and can't find a chat about a venue shortlist that she wrote last month in her personal one. She suspects that it was deleted.

Declining the in-place upgrade made the Team plan a separate Claude organization. Data isn't shared between separate accounts, so a chat from her personal account doesn't appear in the Team organization, and the team's data doesn't appear in her personal account.

To reach the shortlist, she switches accounts. She clicks her initials or name in the lower left corner and selects the account that she wants to access, in this case the personal one. The same steps take her back to the Team organization afterward.